**Q: I've sat through plenty of webinars where I left with nothing but notes. If I spend 90 minutes on the Claude security workshop that Anthropic did with Tenex, do I get anything my team can reuse?**

According to its description, "Claude for Security Leaders: Cyber 101 Virtual Workshop with Tenex" sends attendees home with the triage skill and the prompts from the session, ready to use with their team, plus a clear first step. Triage in this workshop means sorting security findings, ranking what matters and deciding who fixes what, which attendees practice with Claude on a fictional week of findings during the hands-on part.